**Decision Guide: Using tres-erp-rule-suggestions and Its Transaction Profile**

**Does the request call for this skill?** The tres-erp-rule-suggestions skill in the TRES Finance plugin for Claude Code is triggered when a user asks to create, review, or fix ERP rules or accounting mappings for an organization. It is also marked `user_invocable: true`.

**Should the transaction profile be built?** The file `transaction_profile.txt` is optional and is skipped if the user says so. When it is built, it lists transaction counts in six sections:

```
WALLETS (N unique):
  <platform>:<identifier> (<name>) | X txs

TAGS (N unique):
  TAG_NAME: X txs

ASSET CLASSES (verified):
  Asset Name: X txs

ASSET CLASSES (unverified):
  Asset Name: X txs

FINANCIAL ACTIONS:
  action_type: X

WALLET x ASSET CLASS:
  <wallet> → Asset1 (X), Asset2 (Y)
```

**Which grouping answers which question?** For asset classes, the skill groups `subTransaction` by `asset.assetClass.name` and `asset.assetClass.verificationStatus`, with a limit of 500. For financial actions, it groups by `type` with a limit of 50. For top counterparties, it runs one query grouped by `sender` and another grouped by `recipient`, each limited to 30.

**Which tag applies when a transaction has two?** According to the skill, tags come from system-assigned classification activities (`tx.classification.activity`, for instance INTERNAL TRANSFER or STAKING REWARDS) and from user-assigned custom activity labels (`tx.customActivityLabel.labelValue`). The rule engine's `tags` filters treat the two kinds as equivalent. Where both exist, the custom label overrides the classification.